**Adding a person under the `allowlist` policy**

`allowlist` is the locked state of the Telegram plugin in Anthropic's claude-plugins-official repository, and the `/telegram:configure` skill gives two ways to add someone while in it. The new person can hand over their numeric Telegram ID, which they get by messaging @userinfobot. Alternatively the user briefly changes the policy, has the person DM the bot, pairs them, and flips back:

```
/telegram:access policy pairing
/telegram:access pair <code>
/telegram:access policy allowlist
```